Dana leads a four-person recruiting team and wants an AI assistant that already knows how her group works. She is tired of a generalist that starts from zero each morning. Anthropic announced support for plugins in Cowork, the product in which a user sets a goal and Claude delivers finished work. A Cowork plugin is a bundle: it can hold any skills, connectors, slash commands, and sub-agents together in one package. The purpose of the bundle is to turn Claude into a specialist for a particular role, team, and company. For Dana, that means choosing the skills, connectors, slash commands, and sub-agents that suit recruiting at her company and packaging them as a single plugin for Claude to use in Cowork.